**Q: Token Weather saves its turn chart between sessions, yes? Mine came back empty, so I figure that's a bug.**

It doesn't carry the chart over, and the reset is a documented limitation of the mod. Token Weather is a Claude Code mod in the anthropics/claude-code-playground repository that draws a forecast of context window use above the prompt, including a chart of the last 12 turns. Its history of context readings resets in two cases: when the Claude Code session starts, and when the plugin reloads.

After a reset, the chart builds up again from new readings. The mod takes one reading on `session.start` and another on `turn.complete` after each main-loop turn.